**Python: how do I turn an image file on disk into the string the batch request's `data` field wants?**

An image block in a Message Batches API request takes the file as a base64 string. Getting there takes four steps: open the file in binary mode with `"rb"`, read its bytes, pass them to `base64.b64encode`, and call `.decode("utf-8")` to convert the encoded bytes into a string.

```python
import base64

def get_base64_encoded_image(image_path):
    with open(image_path, "rb") as image_file:
        binary_data = image_file.read()
        base_64_encoded_data = base64.b64encode(binary_data)
        base64_string = base_64_encoded_data.decode("utf-8")
        return base64_string
```

The return value becomes `data` in the block's source, as in `{"type": "base64", "media_type": "image/jpeg", "data": get_base64_encoded_image(path)}` for a JPEG.